**I'd like my "budget hit" alert to include the amount spent. Will the cost be known by the time the idle event shows up?**

Yes, provided your handler keeps it. When a Claude Managed Agents session pauses at its spend cap, the stream delivers a `session.usage` event carrying the final cost, and the `session.status_idle` event with `stop_reason.type` of `budget_reached` comes immediately after it.

Because of that order, a client that breaks on the idle event has already received the cost. Store each `session.usage` event as it passes through your handler, then build the alert from the most recent one when `budget_reached` arrives. Don't keep the loop running after the idle to wait for the final cost, since that event came first.